Merch Maker, the plugin on the Claude marketplace that designs custom merch with the user in the chat, has a sign-in step at the point of connection. When a user connects the plugin, they sign in to Merch Maker with an email code. The plugin's marketplace listing places this detail first among the things a user should know about it.